**Multiple-choice quiz: credentials for managing Claude organizations**

**1. A script calls the Admin API for a Claude Enterprise organization. Which credential does it send?**
(a) A Developer API key (b) An Enterprise Admin API key (c) A Console Admin API key

*Answer: (b).* In Claude Enterprise, this key serves the Admin API, the Compliance API, and each other API on the Enterprise Admin API key scopes page. A Developer API key is for the APIs that call Claude.

**2. You created that key in claude.ai. When can you view the full secret?**
(a) Any time (b) Once, at creation (c) Never

*Answer: (b).* The secret, which begins with `sk-ant-api01-`, appears in full a single time. Copy it to a secrets manager immediately.

**3. Which `org:admin` access tokens do the organization webhooks endpoints accept?**
(a) All of them (b) Those scoped to any named workspace (c) Those scoped to the default workspace or to no workspace

*Answer: (c).*

**4. Which `ant` CLI command does an admin run to get a token that isn't scoped to a workspace?**
(a) `ant auth login --profile admin --admin`
(b) `ant auth login --profile webhooks --scope "org:admin"`

*Answer: (b).* It passes `--scope "org:admin"` in place of `--admin` and uses a separate profile name. The export command repeats that name:

```bash
export ANTHROPIC_AUTH_TOKEN=$(ant auth print-credentials \
  --profile webhooks --access-token)
```

**5. Can that `webhooks` profile send a message to Claude?**
(a) Yes (b) No

*Answer: (b).* Holding only the `org:admin` scope, the profile can neither call Claude nor run your usual commands.